An operations engineer studying an agent demo has two questions: how the generated code reached the cloud, and where she could have watched the agent's output. The CLAUDE.md of Anthropic's archived riv2025-long-horizon-coding-agent-demo repository answered both in its status report dated 2026-02-26, which called the end-to-end pipeline fully operational.

Deployment was split across two workflows. The deploy-preview workflow built the app and deployed it to CloudFront. The deploy-infrastructure workflow built the shared/backend code, ran the CDK tests, and deployed the stack. The app build went out through the first workflow, while the CDK stack went out through the second.

For visibility, the output of the agent subprocess appeared in CloudWatch, delivered via Python logging/OTEL. These statements describe the pipeline as it stood on that date; the repository is no longer maintained.